**`_verify_reset_token` and `reset_password` in the sample `AuthSystem`**

`_verify_reset_token`, a helper in the sample `AuthSystem` class from Anthropic's guide "Scaling agentic coding across your organization", decodes a JWT (JSON Web Token) and rejects it with "Invalid token type" unless its `type` claim is `reset`. `reset_password` calls this helper and raises an error for a bad token. With a good token it validates the new password, hashes it and stores it.

```python
# in _verify_reset_token
if payload['type'] != 'reset':
    return {'valid': False, 'error': 'Invalid token type'}

# in reset_password
if not token_data['valid']:
    raise AuthenticationError("Invalid or expired reset token")
```